An audit of a Google Ads account might need to look at how the account is structured, how campaigns are set, Quality Score, match types and negative keywords, along with geography, device performance and Search visibility. Within the HireOtto Marketing Skills plugin in the Claude marketplace, the skill that audits these areas is google-ads-account-health.